"I need balances" can mean several things in TRES Finance, and each has its own report and API type. Spotting change between the current and previous balance points to Balance Trends, `BALANCE_TRENDS`. A past date points to Asset Balances + Time Capsule, `HISTORICAL_BALANCE`, or to Asset Balances - Archives, `ARCHIVED_BALANCES`, for a commit snapshot. Current quantity, fiat and cost basis are in Asset Balances, `RAW_BALANCES`, while a cleaner layout for sharing current figures is Asset Balances V2, `RAW_BALANCES_V2`. Claude Code's guidance for this choice is the tres-report-advisor skill of the TRES Finance plugin.